If a Pro, Max, or Ultra subscriber still sees "Chat" and "Cowork" in Claude's message box while a colleague on an identical plan does not, the staged rollout is a likely explanation. There is nothing to turn on. The subscriber keeps using chat and Claude Cowork as before until the account is moved. What the colleague already has is the new Claude experience, where the two are merged into one entry point. Once a Pro, Max, or Ultra account has it, returning to the two separate options isn't possible.